**`max_pages` in the Claude Cookbook's usage pagination loop**

`max_pages` is a local variable in the Claude Cookbook's Python example for the Admin Messages Usage API (`usage_report/messages`), not a request parameter. Set to 10, it caps how many pages the loop fetches so that the loop cannot run forever. The `model_usage` dictionary is created before the loop, so token totals accumulate across every page fetched.

```python
model_usage = {}
page_count = 0
max_pages = 10  # Reasonable limit to avoid infinite loops
while page_count < max_pages:
    # request a page, add its tokens to model_usage,
    # break if has_more is false or next_page is empty
    page_count += 1
```